On his second day as a QA analyst, Kwame sent Claude a private message asking it to pull in a test repository from the company's self-hosted GitHub. Claude answered with a link instead of the code. He followed it, finished connecting, and then waited for work to begin.

One step remains. In a one-to-one direct message, Claude Tag reaches a registered GitHub Enterprise Server host through the sender's own GitHub Enterprise account. When the sender hasn't connected that account on claude.ai yet, Claude replies with a link for connecting it. After connecting, the sender asks Claude again to add the repository, so Kwame should repeat his request. Claude then adds it provided his account has push access and the company's GitHub App installation on the instance includes the repository.